# End-user attribution staying off in Claude Desktop

A single letter's case decides whether end-user attribution can be on in Claude Desktop after October 7, 2026, 12:00 PM Pacific Time. With the earlier spelling still in managed configuration, the setting reads `false` and attribution remains off. Version v1.40609.0 (2026-08-27) deprecated that earlier spelling, `enduserAttribution`, and the name to deploy capitalizes the U: `endUserAttribution`.